**Permanent storage with a category tag**

Filtered retrieval from the Cognee knowledge graph depends on data being tagged with the right `node_set` when it is saved. Three data categories set that tag: user, project and agent. A Claude Code user who wants something kept permanently and labelled with one of these categories relies on the Cognee Memory plugin's `cognee-remember` component, which takes the category and stores the data.